**Choosing `browser` or `broker` sign-in for inference in Claude Desktop**

The choice between a `browser` and a `broker` sign-in flow for inference credentials entered Claude Desktop's managed configuration on 2026-08-04, in release v1.25927.0. JSON deployments put the value in `authFlow`, nested under `inference` and then `credential`. MDM deployments (plist or registry) have two separate enum keys: gateway sign-in uses `inferenceGatewayOidcAuthFlow`, while Workforce Identity sign-in uses `inferenceVertexWorkforceAuthFlow`.

```json
{
  "inference": {
    "credential": {
      "authFlow": "broker"
    }
  }
}
```